So that a new identity provider behaves as intended from the moment a domain's users can use it, its access and visibility choices are made before it's attached to the domain. Those choices, who can sign in and whether the sign-in page shows it, sit under **Single sign-on** on the provider's page. Before that, the provider is created on the **Identity providers** tab with a recognizable name like "Okta (US)", and its SSO and directory sync are connected. These are the opening steps for split domains, a beta feature for Claude parent organizations enrolled in centralized management (Enterprise plans and Claude Platform).